**How do I avoid executing a custom tool call that has already been answered? Claude Managed Agents, Rust, and my tool has side effects.**

Track the answered IDs, and don't rely on event order. In the beta event stream, a `UserCustomToolResult` can reach you before the `AgentCustomToolUse` call that it belongs to. On each result, remove `result.custom_tool_use_id` from the map of calls that you approved and haven't run yet, and add the ID to a `HashSet`. Then put a guard arm above your other custom tool arm, so that a call with a result falls into a no-op.

```rust
use anthropic::types::beta::sessions::events::BetaManagedAgentsStreamSessionEvents as Event;

let mut closed = std::collections::HashSet::new();

// inside the loop
match event {
    Event::AgentCustomToolUse(call) if closed.contains(&call.id) => {}
    Event::AgentCustomToolUse(call) => { /* handle by permission */ }
    Event::UserCustomToolResult(result) => {
        approved.remove(&result.custom_tool_use_id);
        closed.insert(result.custom_tool_use_id);
    }
    _ => {}
}
```